**Three ways of not answering a question**

Priya writes the desktop interface for a bookkeeping assistant that runs on the TypeScript Agent SDK. When Claude shows a question card, clients do not always answer it. Some press Skip, some write in the chat box, and some close the card. Her first draft labels all three cases "no answer", which hides what happened.

The `AskUserQuestion` tool's output type, `AskUserQuestionOutput`, has an optional `annotations` record. Each entry can hold `preview`, `notes` and `unanswered`. When the app sets `unanswered`, it chooses one of three values: `skipped` if the user skipped the question, `replied_in_chat` if they sent a chat message instead, or `dismissed` if they closed the question. Priya maps her own interface events onto those values.

```typescript
// Keys are Priya's own UI event names.
const unansweredFor = {
  skipButton: "skipped",
  chatMessage: "replied_in_chat",
  closeButton: "dismissed",
} as const;
```